**Why plugins in `.claude/skills/` stop loading after a lockdown**

After an organization restricts Claude Code plugins, users may find that plugins kept in `~/.claude/skills/` or a project's `.claude/skills/` no longer load. This affects folders carrying a `.claude-plugin/plugin.json` manifest, known as skills-directory plugins; the allowlist does not touch a plain `SKILL.md` lacking that manifest. Two managed settings can cause it. Locking any customization type through `strictPluginOnlyCustomization` stops these plugins whatever the allowlist contains. Otherwise, any `strictKnownMarketplaces` allowlist stops them unless it includes `{ "source": "skills-dir" }`, an entry that corresponds to no marketplace.